The context window of a Claude model decides how many images one API request may hold. Models with a 200k-token context window accept up to 100 images per request, and every other model accepts up to 600. The request size limit can be reached before the image count. The claude.ai app follows its own rule, counted per message: up to 20 images, and no single image larger than 10 MB.